**Removing a memory while a running agent is editing it**

A deletion made in a memory store does not always stick. If a self-hosted Claude Managed Agents session (beta) has the store attached with `access: "read_write"` and its agent modified the same memory's file since the last sync, the worker uses that file to re-create the memory when it next syncs. The agent's text survives and the removal is reversed. Among the conflict outcomes, this is the result for a memory deleted in the store and changed in the sandbox.